**Plan mode in Claude Code**

Plan mode is the Claude Code feature used to scope work. It is one of several ways to steer a long session, alongside directing compaction so that summaries keep what matters and using the rewind menu to course-correct. The Claude Academy course Claude Code in Action teaches plan mode in its material on steering the work.